Four answers are open to the person once a subagent-as-tool change has been scored: keep it and continue, keep it and stop, fix it, or revert it. They are offered in one question, "Keep it and go on to <next item>? keep and go on / keep and stop / fix / revert", where `<next item>` stands for the next worklist entry. Only after the person chooses is the item ticked in `PLAN.md` with the numbers and that decision. This exchange closes step 4 of the skill in Anthropic's single-agent-loop-kit.